This default block of the Anthropic Terraform provider sets only `organization_id`, so it uses whichever Claude API credential the environment provides:

```hcl
provider "anthropic" {
  organization_id = var.organization_id
}
```

That might be a federation profile in `ANTHROPIC_PROFILE` or the active `ant auth login` profile. Running `ant auth login --profile research` moves the block onto the research profile as well, unless an environment variable comes earlier in the credential lookup order. If that profile belongs to a different organization, the provider stops with an error before any plan or apply. Switch back with `ant profile activate default`.